Two similar bugs gave a fleet-maintenance developer two different messages. Her tool finder is slow, so she sometimes replied early with a "still searching" note plus the pointers found so far, and sometimes replied once at the end with a note plus pointers.

Both replies put other content beside `tool_reference` blocks. On the Claude Messages API, an ordinary final result built that way returns `cannot be mixed with other content`. With async tools, a running result (`status: "running"`) or a late result (one sent after an earlier result of the same call) returns ``a `tool_result` that holds a `tool_reference` block`` instead. That second error applies even when the block stands alone.

One habit avoids both 400 errors: for any tool that can return `tool_reference` blocks, wait until the tool has finished, send one final result, and keep other blocks out of it.